**Getting CLI-style settings in an Agent SDK program**

A developer who wants an agent to load the same filesystem settings that the Claude Code CLI loads has nothing extra to configure in the Claude Agent SDK. User settings, project settings, and local settings are all read from disk by default. The default applies whenever a `query()` call omits the option that selects these sources, which is named `settingSources` in TypeScript and `setting_sources` in Python.